A spinner beside a sent message, replaced by a check mark once the agent has processed it, needs a signal from the Claude Managed Agents session. The event stream provides one through the `processed_at` field. Inside a TypeScript loop over the stream, branch on it and call your own UI functions:

```ts
if (event.type === 'user.message') {
  if (event.processed_at == null) onQueued(event.id)
  else onProcessed(event.id, event.processed_at)
}
```

The same approach serves other events you send, though `user.tool_result`, `user.custom_tool_result` and `user.define_outcome` have a timestamp from first sighting and should be acknowledged at once.